**Why Claude chimed in, and when you need to tag it**

Deshawn, a school operations coordinator, shares a Slack message with two office staff and Claude. He notices that Claude sometimes answers remarks nobody addressed to it, and he also wonders whether he must tag it on every follow-up.

Claude Tag follows three rules in a group DM, which is a Slack direct message among several people. Claude reads the top-level messages there, including the ones that don't mention it.

- When someone mentions `@Claude` at the top level, Claude replies in a thread under that message.
- When someone replies in a thread that started with an `@Claude` mention, the reply reaches Claude without another mention.
- When someone posts at the top level without a mention, Claude decides whether to reply.

Deshawn can skip the tag inside such a thread. The unprompted answers come from the third rule.